**What the Claude Cookbook zoom tool does on each call**

The zoom tool turns a pixel region requested by Claude into a magnified image. It first maps the coordinates onto the full-resolution original, which may be larger than the copy Claude saw, and crops the region from there. It then scales the crop up to the largest size the model's image budget allows and returns it. Because the crop comes from the original and not from the downscaled copy, the zoom works with every pixel the image has.